**Q: Hi! We answer a flood of short questions all day, users hate waiting, and each answer gets validated automatically. Is Opus overkill here?**

Try Claude Haiku 5.5 first. It suits high-volume, latency-sensitive work whose outputs you can check, which describes your setup.

On the GPQA Diamond benchmark, Haiku 5.5 at its default `medium` effort reached 85% accuracy. Claude Opus 5.5 and Claude Sonnet 5.5 each reached 91%. Per correct answer, Haiku 5.5 cost about a twentieth of what Opus 5.5 cost and about a tenth of what Sonnet 5.5 cost.

The accuracy gap is why checkable outputs are part of the recommendation. Measure cost per completed task on your own questions, counting the failed attempts and retries, because those are billed as well.